Plugins, themes and templates are three parts of the NotePlan app on macOS that can be controlled from an MCP server offered in the Claude marketplace. The server is Noteplan, and the capability is stated on its marketplace page in the words "Control plugins, themes, and templates." The plugins meant here are NotePlan's own, while Noteplan itself is a plugin for Claude.